**Carrying an analysis from a spreadsheet into a deck**

Yuki, a school district analyst, studies enrollment figures in Excel and then presents them in PowerPoint. Her habit is to keep a scratch note of findings, so she can explain everything again to an assistant once she switches apps.

With Claude for M365, the Claude-powered add-ins for Microsoft 365, she has less to repeat. Claude for Excel, Claude for PowerPoint, Claude for Word, and Claude for Outlook share conversation state. That means what happened in one app informs the actions Claude takes in the others. Yuki can work through the enrollment trends with Claude for Excel, move to PowerPoint, and ask Claude for PowerPoint to generate slides on those trends. The earlier Excel conversation informs that work. The same sharing applies if she next writes a memo in Word or an email in Outlook.